**Resuming paused code in the same sandbox**

When Claude's script stops to wait for a tool result, the follow-up request has to say which sandbox holds the paused code. Leaving that out during programmatic tool calling makes the Claude API reject the request. Outside a pending call the same value is a choice: sending it keeps state from the earlier request, and omitting it creates a new container. The value is the container ID, returned as `id` in the response's `container` field and sent back through the `container` request parameter, as in this Python SDK argument:

```python
container="container_xyz789",  # Reuse the container
```